**Timeline of an afternoon: one session, one unanswered call**

The following invented timeline traces a Claude Managed Agents session on Amazon Bedrock (beta). Its tools run on Amazon Bedrock AgentCore Runtime, which gives each session its own container, and its agent toolset (the built-in tools) has the `auto` permission policy.

**13:00.** The agent makes a tool call, and the call runs immediately. Running without approval is one of the three results that `auto` allows.

**13:04.** A second call is denied, which is another possible result. To evaluate calls like these under `auto`, the service can send extra model requests. The Charges section of AWS's guide to Claude Managed Agents explains how AWS charges for them.

**13:09.** A third call produces the remaining result: it waits for approval. Had the policy been `always_ask`, all three calls would have waited.

**13:10.** The client does nothing. It was first written for the Claude API, where the agent toolset's calls don't wait by default, and nobody added code for confirmation requests.

**16:00.** The session is still waiting. No time limit applies to a confirmation request, so the wait ends only when the client acts. The container offers no such assurance: on AgentCore Runtime, a long wait can outlast the session's container and the files inside it, including any that the agent wrote earlier.

**16:20.** A developer notices and weighs the two ways to end the wait, which are to respond to the confirmation request or to interrupt the session. She responds.

**16:45.** She adds confirmation handling to the client. When several calls need an answer, the new code sends each confirmation in its own request.